An operations engineer, Tomás, has an agent that answers shipping questions. Its database connection comes and goes, and he wants Claude to be offered the query ability only while the connection is up.

The Anthropic TypeScript SDK's tool runner, `BetaToolRunner`, can change tools mid-run through `addTools()` and `removeTools()`, called inside the loop that iterates over the runner. These methods rely on the `inline-tools-2026-09-15` beta. The runner doesn't add that beta itself, so Tomás must pass it in `betas`:

```ts
const runner = anthropic.beta.messages.toolRunner({
  model: 'claude-sonnet-5-6',
  max_tokens: 1000,
  betas: ['inline-tools-2026-09-15'],
  messages: [{ role: 'user', content: 'How many orders shipped late last week?' }],
  tools: [readFileTool],
});

for await (const message of runner) {
  if (database.justConnected()) {
    runner.addTools(queryDatabaseTool);
  }
  if (database.justDisconnected()) {
    runner.removeTools(queryDatabaseTool);
  }
}
```

Here `database`, `readFileTool` and `queryDatabaseTool` are his own objects.